**If I set `CLAUDE_CODE_DISABLE_MOUNTED_DRIVE_RM_PROMPT=1`, does that only cover subfolders, or the whole drive too? I'd like a concrete case.**

It covers both. When Claude Code starts with that variable set to `1`, the mounted drive prompt (the extra approval for a recursive `rm` on listed drive paths) stops for an entire drive such as `/Volumes/USB` and for the other listed mounted drive paths as well.

Here is a concrete case. You have an allow rule for `Bash(rm *)`, you use Manual mode (config value `default`), and your working directory is `/Volumes/USB`. Claude runs:

```bash
rm -rf build
```

That command goes through without asking you. Other checks remain active: your working directory itself is still a critical path, and targets containing a `*` or lying outside your working directories still prompt.